An owner of a municipal records organization writes to the tenant administrator, Joon, in confusion. Joon said yesterday that one level of access had been taken away from their group, yet the owner can still see its name. Did the change fail?

It is expected behavior in Claude for government. When an organization's allocation for a seat tier is set to 0 on the **Seats** page in the tenant admin portal, the tier does not disappear for that organization's owners. They can still see it among the tiers that the organization has no seats on. Seeing it does not let them use it: an organization can place people on a tier from the pool only while it holds seats on that tier. Joon can reply that the tier is visible but cannot be assigned at 0.